**Q: What does the Abo Fles Pane side panel actually show? Costs? Settings?**

Both, according to its Claude marketplace listing. Abo Fles Pane is a plugin that puts a pane next to your chat for Abo Fles, and the listing names five things the pane displays:

- what to do next
- what is running
- where you left off
- what every agent cost
- your part of the weekly limit

Settings are covered too: the listing says the pane provides an editor for every setting. Abo Fles Pane is a companion of the Abo Fles plugin and needs that plugin, so the pane's display and its editor depend on having Abo Fles as well.